The first hour of a security incident is the subject of a plan that attendees write in a free Anthropic workshop. They build this first-hour incident response plan with clear owners assigned, and they take it with them when the session ends. The exercise is called "Plan your first hour," and the workshop is "Cyber at the Frontier, Level 1: Defend at the Speed of AI."